Customers of a genealogy service watch an agent search old parish and census records, and they enjoy following the trail. The product owner wants richer, friendlier updates along the way. So far the prompt holds only prohibitions, such as "don't go silent" and "don't sound robotic," and the results disappoint.

Progress narration on Claude Opus 5 can be increased or restyled through the prompt, the same lever that reduces it. The developer should explicitly describe what updates should look like and provide examples. For this product, the prompt could ask for two warm sentences after each record search, naming what turned up and where the search goes next, followed by a few sample updates in that voice.

The prohibitions are the weaker tool. With Claude Opus 5, positive examples of the desired communication style tend to be more effective than instructions about what not to do.